Mei runs a two-person tutoring startup and watches her spending closely. Halfway through a guided session for building her first agent, she notices how much explanation accompanies every step and asks whether that uses extra tokens.

It does, and the README of anthropics/launch-your-agent says so. launch-your-agent is an educational Claude Code skill: it walks the user through composing managed-agent primitives, the building blocks of Claude Managed Agents, to solve their problem. The README states the cost of that approach directly: "Because it explains each step, it's more token-intensive than a purpose-built agent would be." For Mei, the additional tokens go to the step-by-step explanation of how the primitives combine to solve her problem, and she should expect higher token use than from an agent built for that single purpose.